The Cortellis CMC Intelligence MCP connector for Claude provides one tool, named `Cortellis_CMC_Intelligence_Agent`. The connector uses the Model Context Protocol (MCP) to link Claude to Clarivate's human-curated global regulatory content on chemistry, manufacturing and controls (CMC), and this tool is the only entry in the Tools part of its Claude marketplace listing.